**`role`, `organization_role` and `workspace_role` in the Claude Admin API**

These three keyword arguments all assign a role in the Anthropic Python SDK, and each belongs to specific methods under `client.beta.organization`. `role` is used by `users.update` and `invites.create`. `organization_role` is used by `service_accounts.create`. `workspace_role` is used by `workspaces.members.add` and `service_accounts.workspaces.add`, with a value such as `"workspace_developer"`. The service account methods need an `org:admin` OAuth token.

```python
org = client.beta.organization
org.users.update("user_...", role="developer")
org.invites.create(email="user@example.com", role="developer")
sa = org.service_accounts.create(name="inference-worker", organization_role="developer")
org.workspaces.members.add("wrkspc_...", user_id="user_...", workspace_role="workspace_developer")
org.service_accounts.workspaces.add(sa.id, workspace_id="wrkspc_...", workspace_role="workspace_developer")
```